**Q: Is there a separate endpoint for running actions on a Zoom Events VOD channel, apart from the normal update call?**

There is. The Zoom Events API performs Video On-Demand (VOD) channel actions through a POST request to an `actions` path beneath the channel:

```
POST /zoom_events/hubs/{hubId}/vod_channels/{channelId}/actions
```

Its operation ID is `vodChannelActions`, and the request needs both the hub ID and the channel ID. It is distinct from `UpdateVideoChannel`, which is a PATCH on the channel path itself. The Events reference in the Zoom plugin, a partner-built Claude plugin in Anthropic's knowledge-work-plugins repository, summarizes the operation as "VOD channel actions" and counts it among the nine Video On-Demand operations. The base URL is `https://api.zoom.us/v2`.